**Restarting when a timed-out exchange left no link**

Consider a Linked billing flow (beta, Claude Platform OAuth) in which the exchange of the authorization code times out and the retry comes back with `invalid_grant`. Before doing anything else, find out whether a connection exists between the customer's Claude organization and your user profile. When the customer turns out not to be linked, the flow has to begin over, and its restart point is the pushed authorization request.